On a Saturday evening, a man planning a family outing wants to know whether a garden center will be open the next day. Its website gives no hours, and he would prefer not to make the call himself.

If he has connected the Speko plugin from the Claude marketplace, he can hand the call to Claude. He gives the number and says, "Call this number and ask if they are open on Sunday." Claude places the call from a number on his Speko account, so the outgoing line belongs to that account. When the call ends, Claude brings back two things: the transcript, which is the written text of the conversation, and the recording. He can read the answer or listen to exactly what the person at the garden center said.